Responsibility for all Texans, across their geographic, medical, and socioeconomic diversity, is how the University of Texas System views its role, according to Anthropic's customer story on its Claude-powered patient screening with Qualified Health. Scaling clinical reasoning "to everyone, everywhere is a really inherent social good," said the person who chairs AI work across all of the system's health institutions: Dr. Peter McCaffrey, Chief Digital and AI Officer at the University of Texas Medical Branch.